**Q: What goes in `scope_id` when I list files? I want only what one Claude Managed Agents run produced, and I tried the agent's ID.**

Use the session's ID. In Claude Managed Agents, the agent is a reusable config and each run of it is a session. Output files are looked up by the session:

```
files.list({scope_id: session.id, ...})
```

Here `session` is the session you created for that run, and `...` stands for the call's other arguments. The artifacts themselves land in the `/mnt/session/outputs/` directory. So if your agent generates, say, a set of release notes, look for them under that directory, and have your application find them by passing `session.id` as `scope_id`.